Jun writes the client side of an internal assistant for a logistics firm. The tool list comes in five parts, and whenever the saved copy of any one part gets too old, his code downloads all five again. He wants to cut that traffic.

The Model Context Protocol (MCP) specification, version 2026-07-28, caches each page of a paginated list separately. When a cached page expires, meaning that its `ttlMs` freshness period in milliseconds has passed, the client SHOULD re-fetch that page using its cursor, the request parameter that selects the page. If only page four of `tools/list` is stale, Jun resends `tools/list` with page four's `cursor` the next time the data is needed. Two exceptions apply: a client that needs a consistent snapshot SHOULD restart without a cursor, and an invalid cursor means discarding all cached pages and restarting.